**Safe to start the next pipeline step on `"end_turn"`?**

*Our orchestrator launches a follow-up job whenever a Managed Agents session idles with `stop_reason.type` equal to `"end_turn"`. I've always read that value as a clean finish.*

In Managed Agents, that value doesn't prove a clean finish. A turn that a safety classifier stopped (a refused turn) can also report `"end_turn"` in `stop_reason.type` on the `session.status_idle` event, so your follow-up job could start after a refusal.

Before launching it, look at `stop_details` on the same event. If it isn't `null` and its `type` is `"refusal"`, the turn was refused whatever `stop_reason.type` says. Treat a `stop_reason.type` of `"refusal"` as a refusal as well. Managed Agents support for streaming refusals is in beta on the Claude API and Claude Platform on AWS.